A data analysis eval (short for evaluation) shows how Claude might work with your data, and Claude Academy's Claude 101 course lays it out in four steps. Find a dataset you have analyzed manually. Create prompts that ask Claude to do that analysis for you. Compare Claude's results with your originals. Then note patterns and refine your prompt accordingly. One pattern the course offers as a possibility is that Claude gets the right numbers but misses the overall patterns in the data.